**I assumed an MCP tunnel in Claude Enterprise could carry as many routes as we like. After today's batch of additions the tunnel client is complaining. Was I wrong?**

Yes, a tunnel has a route limit. When your routes go over it, the tunnel client logs `exceeds limit 100`. You have three ways forward:

- Remove routes.
- Move some routes to another tunnel.
- Ask your Anthropic account team about the route limit.

If you spread routes across tunnels, note that the number of tunnels is also capped: claude.ai shows an Owner **Limit of 10 tunnels reached** at that point. Removing a tunnel to make room archives it, which is permanent.